A tabletop role-playing app carries a campaign log of about 100,000 tokens in every request. Before letting players toggle a "dinner break" mode that stores the log longer, the developer needs a price for that toggle.

Raising a conversation's prompt cache duration on the Claude API from 5 minutes to 1 hour rewrites the whole prompt on the first request that adds a turn. Anthropic's October 21, 2026 measurements, at list prices with just over 100,000 tokens and `max_tokens` at 16:

| Model | Turn that read the cache | First 1-hour request adding a turn |
| --- | --- | --- |
| Claude Fable 5.1 | $0.026 USD | $2.01 USD |
| Claude Opus 5.5 | $0.020 USD | $0.80 USD |
| Claude Sonnet 5.5 | $0.010 USD | $0.40 USD |
| Claude Haiku 5.5 (long context prices) | $0.005 USD | $0.10 USD |

On Claude Opus 5.5 or Claude Sonnet 5.5, the toggle costs as much as 40 such cached turns.